**If Claude does the computing, what do I still control?**

Experienced backend dev here. I like the idea of handing heavy computational jobs to Claude, but what's the division of labor when I pair the Anthropic Files API with the code execution tool?

You delegate the complex computational task, and Claude acts as a coding assistant that can actually execute code and iterate on its solution. The code execution tool is where that happens: Claude runs Python in an isolated Docker container. Your control sits at the edges, through the Files API. You manage the inputs by choosing which files to upload and reference by ID, and you manage the outputs by downloading the files Claude generates, such as plots or reports.